Between 8 and 12 risks across 4 categories, 5-10 competitors, and 3-4 executives profiled at 300-400 words apiece are the counts required in one deliverable of an Anthropic equity research workflow. Alongside these come the company's overview and history, an analysis of its products and services, an overview of its industry, and sizing of the total addressable market (TAM). The whole is 6,000-8,000 words long and is called the Company Research Document, which Task 1 of the initiating-coverage skill in the financial-services GitHub repository produces.